How does a pod on Azure Kubernetes Service learn the Client ID of its user-assigned managed identity when it authenticates to the Claude API with Entra Workload Identity? The ID arrives in the environment as `AZURE_CLIENT_ID`, placed there by the `azure-workload-identity` webhook. The webhook takes it from the metadata of the Kubernetes ServiceAccount that the pod runs as. You set it on that ServiceAccount with the annotation `azure.workload.identity/client-id`:

```yaml
metadata:
  annotations:
    azure.workload.identity/client-id: <IDENTITY_CLIENT_ID>
```